**Monthly API credits when a Claude plan is cancelled or refunded**

Monthly API credits, which are included with Claude Max, Ultra, and Team plans, stop being issued once the plan is cancelled or refunded. Credits that the account already holds aren't taken away early: they stay usable until they expire, and expiry comes at the end of the billing cycle. These credits weren't purchased, so they can't be refunded themselves.